**My company has Claude Team. When I connected Microsoft 365, nothing asked whether I wanted a personal or work account, and then sign-in failed. I assumed any of my Microsoft logins would do. Is that wrong?**

Yes. Claude Team and Enterprise plans support work or school accounts only in the Microsoft 365 connector, so a personal login such as an Outlook.com or Hotmail address won't be accepted there. If you have a work or school account and the connector didn't ask which account to connect, confirm that this work or school account is the one you're actually signing in with. Personal Microsoft accounts can be connected on Free, Pro, Max, and Ultra plans.